When a gateway, a platform or a reseller sends Claude API traffic for many customers, it helps if a safety enforcement action can land on the customer concerned and not on the whole organization. That requires each request to be tied to a customer, and untagged requests are tied to none. The mechanism is the user profile: register each customer once through the `/v1/user_profiles` endpoints, then attribute that customer's requests to the profile.